**Does Claude Code have any way to follow a background script's events while the script is still running?**

Yes, the Monitor tool covers that. The release notes for Claude Code 2.1.98, dated April 9, 2026, introduced Monitor as a tool for streaming events from background scripts. If you have a script running in the background and want its events streamed into your Claude Code session, Monitor is the tool to look for. Running `claude --version` tells you whether your installed version is 2.1.98 or newer.